A finance-minded deal lead looks over a contract review spreadsheet and asks why no column says how sure each answer is, as a percentage. The absence is deliberate. The Excel Output Spec of the tabular-review skill, in Anthropic's corporate-legal plugin (repository anthropics/claude-for-legal), tells Claude not to write a confidence percentage column.

The spec's reasoning is short: "It's not information. The state + quote is the signal." Each cell has a state, one of `answered`, `unclear`, `needs_review` or `not_present`, shown on the `Review` sheet through the cell's fill. The supporting quote and its location appear in the cell comment and in the hidden `_source` column. The deal lead judges an answer by reading its state and the quoted language.